Which credentials a Zoom Rivet module needs depends on how it authenticates and whether it receives events. A User OAuth module calls for `redirectUri` and `stateStore`, while an S2S (server-to-server) module calls for `accountId`. Receiver flows must have `webhooksSecretToken`, which is used for webhook verification. Every module's auth flow also takes a `clientId` and `clientSecret`. These requirements for `@zoom/rivet` come from the Rivet SDK 5-Minute Preflight Runbook in the partner-built Zoom plugin of Anthropic's `anthropics/knowledge-work-plugins` repository.